Claude Sonnet 5 (`claude-sonnet-5`) can migrate directly to Claude Opus 5.6, at higher prices for input and for output. Among the changes for Messages API code, Claude Opus 5.6 offers no way to disable thinking and no way to force a tool call. Its default effort is also lower than the Claude Sonnet 5 default. A developer who needs a tool call on Claude Opus 5.6 asks for it in the prompt.